"Local session" and "remote session" are the two session terms used with the Compliance API, and they differ by where the session runs. A local session runs on a user's machine. A remote session runs in the cloud. The distinction matters in error handling because some errors are tied to local sessions; for example, the local session messages endpoint can return a 400 when a page of a very large session's transcript is too large to read.